`interleaved-thinking-2025-05-14` does nothing in two cases on Claude Platform. The first is Claude Opus 4.6, which accepts extended thinking (type `"enabled"`, deprecated) but thinks between tool calls only under adaptive thinking. The second is any model that rejects the `"enabled"` type altogether. On those models adaptive thinking interleaves, meaning it thinks between tool calls, without any beta being sent.